Stamping the current date and time into a prompt can turn caching into pure write cost. Consider a Claude Messages API prompt with five static blocks and a sixth holding a timestamp plus the user message, where only the sixth is marked for caching. The first request writes an entry. On the second, the new timestamp has altered the hash, and the search back through blocks 5 to 1 meets no entry because none was written there. The culprit is the position of `cache_control`, which sits on the timestamped block, so reads never happen.